File events in the hookify plugin (`event: file`, which triggers on the Edit, Write and MultiEdit tools) offer four fields that a rule condition can check:

- `file_path`: the path to the file being edited.
- `new_text`: new content being added, for Edit and Write.
- `old_text`: old content being replaced, for Edit only.
- `content`: the file content, for Write only.

Hookify is a plugin in Anthropic's claude-plugins-official repository that defines hooks through markdown rule files.